**How many deferred tool calls can wait at once in Claude Code?**

An integration that runs `claude -p` as a subprocess never has more than one paused call to handle from a single Claude response. Suppose Claude issues three tool calls together and a `PreToolUse` hook, which runs before each tool call, answers `"defer"` to all three. The earliest can remain pending, while the other two are refused, Claude is told to repeat them, and the repeats pass through the hook again. Versions earlier than v2.1.349 held one call and left the rest unrun. To learn which call is waiting, read `deferred_tool_use` in the result.